A single write action is available when Claude works with Cafeteria's research on young consumers: a notification to the Cafeteria team about a custom research table that the user requested. The tools that handle the data itself only read it. This split between read-only data tools and one notification describes the Cafeteria connector for Claude, used by brand and research teams with a Cafeteria account.